**Do the employment-legal investigation checklists track Upjohn warnings, or only for HR cases?**

All of them track it. Each of the four sources checklist templates in the internal-investigation skill of Anthropic's claude-for-legal employment-legal plugin ends with Upjohn warning documentation. It is item 11 on the HR, financial misconduct and executive misconduct lists and item 10 on the whistleblower list. The HR template spells out what the item involves, which is confirming that the warnings came before the interviews and were documented:

```yaml
  - id: 11
    source: "Upjohn warning documentation — confirm interviews were preceded
             by Upjohn warnings and documented"
    status: open
    notes: ""
```

The other three templates give the item simply as "Upjohn warning documentation".